**We're repackaging a skill our organization already has, say `account-research`, inside a new plugin with the same skill name. Will that upload work?**

Not into the library marketplace. When a plugin is going there and one of its skills has the same name as an organization skill, `POST /v1/organizations/plugins` returns `409` with `skill_name_taken`. The library marketplace is also the default destination when `marketplace_id` is omitted, so a plain create call in the Plugins API (Claude Enterprise organizations only) meets this check.

There are two fixes. Rename the skill inside the plugin, or remove the organization skill in claude.ai, and then upload again. The conflict concerns the skill's name; a clash on the plugin's own name is reported as `plugin_name_taken` instead.